The Compliance API Security posture endpoint, `GET /v1/compliance/organizations/{organization_id}/security_posture`, reports results for an organization's security controls, and those results do not depend on settings alone. A result can change with no setting changed. Two examples are an end date arriving and Anthropic changing a recommended value. A difference between two responses is therefore not proof that someone edited the organization's configuration.